A volunteer coordinator at a community theater writes meeting notes in Evernote, and the to-dos are scattered through them. On Monday morning she wants to see the most important items that fall to her, push back one deadline, mark another item finished and add a reminder about costume rentals.

The Evernote MCP server manages tasks inside notes. It is the connector between an Evernote account and AI tools, listed as the Evernote plugin in the Claude marketplace. Its listing says that it can create tasks, update their status and due dates, and find the tasks that a user owns or has been assigned, filtered by priority. For the coordinator, the priority filter narrows her owned and assigned tasks to the important ones. A due-date update moves the deadline, a status update closes the finished item, and a new task covers the costumes.